The IT administrator at an architecture studio connected the staff's work accounts to Claude long ago and never touched the settings for sending email or posting messages. Those actions have stayed off on their own, and she assumes that they will remain off.

That default is scheduled to change. In Claude's Microsoft 365 connector, write tools are the tools that act on data: sending email, changing calendar events, creating files and sending Teams messages. For work or school accounts, on or after December 9, 2026, write tools that are still blocked by default will be turned on and set to Needs approval.

The exception is an explicit admin choice. A write tool that the admin has set to Blocked stays outside the change, and the same is true when the whole connector is set to Blocked. If she wants the tools to stay off, she should set them to Blocked herself.